**Where Anthropic documents its deployment decisions for Claude Mythos 5.1**

Specifications say what a model offers: Claude Mythos 5.1, for instance, has a 1M-token context window and 128K tokens of maximum output, matching Claude Fable 5.1. Numbers like these do not describe what Anthropic decided about deploying the two models. Those deployment decisions are written up next to the models' safety evaluations, in a single document that covers both. That document is the Claude Fable 5.1 and Claude Mythos 5.1 system card, which can be read at https://www.anthropic.com/claude-fable-5-1-mythos-5-1-system-card.